A member's `configs` entry in the Claude API's computer use or browser use toolset does not accept `cache_control`, the prompt caching breakpoint marker. The reason is how these toolsets load: their members arrive together as one definition rather than as separately defined tools. To cache such a toolset, put `cache_control: {"type": "ephemeral"}` on the toolset entry, which places the breakpoint after the toolset's definition.